Customers who cancelled, recent buyers and lost deals, and new users are three groups a team might want to interview. For cancelled customers the study is an exit interview that ranks fixes by revenue at risk. Buyers and lost deals are covered by win/loss interviews, and new users by onboarding and activation research. All three appear among the typical uses in the Claude marketplace listing for Perspective AI.